**Deleting a Claude API file from the command line**

Two values are needed to remove a file from a terminal through `api.anthropic.com`: the file's ID and an API key. Put the ID in `FILE_ID` so that it ends the URL, and put the key in `ANTHROPIC_API_KEY` so that it follows `Bearer` in the `Authorization` header. Adding the `DELETE` method and a version header completes the request:

```bash
curl https://api.anthropic.com/v1/files/$FILE_ID -X DELETE -H 'anthropic-version: 2026-10-21' -H "Authorization: Bearer $ANTHROPIC_API_KEY"
```

This command invokes the Claude API's Delete File endpoint.